Which Model Context Protocol (MCP) SDK documentation to load depends on the language and version in use. Python work calls for `https://raw.githubusercontent.com/modelcontextprotocol/python-sdk/main/README.md`. TypeScript work on v2 calls for `https://raw.githubusercontent.com/modelcontextprotocol/typescript-sdk/main/README.md`, with the full docs index at `https://ts.sdk.modelcontextprotocol.io/v2/llms.txt`. Only projects on v1 of the TypeScript SDK should read the `v1.x` branch version, `https://raw.githubusercontent.com/modelcontextprotocol/typescript-sdk/v1.x/README.md`. These addresses are given in the framework documentation step of the mcp-builder skill, Anthropic's guide to creating MCP servers in the anthropics/skills repository.